**High risk vs. Medium risk: practical difference?**

*Both show as flagged in my self-hosted Claude Managed Agents results. What changes between them?*

Risk detection flags sessions at either level, but a **High risk** session has two further effects. It goes into the email sent after a daily check, as long as email is set up. It also counts toward automatic pause, but only if the session was created in the last 24 hours.

A **Medium risk** session is flagged and triggers no email, so don't rely on your inbox to learn about it.

The 24-hour condition matters because checks cover the last 28 days. A five-day-old session rated High risk is flagged and can be emailed, yet it doesn't count toward automatic pause.